Some teams have a workflow that no existing Claude plugin (a file bundle that teaches Claude a specific job) handles, even after customization. Others want their standards, judgment calls and process docs packaged into one shared playbook, or need Claude to pull from particular data sources, apply particular criteria and produce a particular deliverable. Each of these needs points to building a plugin from scratch. For a common role like Sales, Finance or Legal, Anthropic's pre-built plugins are another starting point, and adding company context can help tailor them.